**`StreamEvent` (Claude Agent SDK)**

`StreamEvent` is the Claude Agent SDK message type that holds raw API streaming events, such as text deltas and chunks of tool input. It supports live streaming in real time. The SDK emits it only when partial messages are enabled. The option is named `include_partial_messages` in the Python SDK and `includePartialMessages` in the TypeScript SDK. With partial messages left off, no `StreamEvent` appears in the stream.